# Served is not the same as stored

On a Claude API message thread, a successful reply does not prove that the API saved the request. A continue request builds on a stored response, so an unsaved one shows up a step later as a 404 error. Threshold compaction (beta, `compact_20260112` edit with `pause_after_compaction` set to `true`) creates four situations where storage is missing.

| Situation | What the API does |
|---|---|
| The request reaches the trigger | Stores nothing from it, with or without a summary |
| The `compaction` block is misplaced | Might serve the request without storing it |
| The block has a value in `encrypted_content` | Serves the create request, doesn't store it |
| A create request keeps messages before a block that has a summary | Serves it, stores no thread, and doesn't say so |

**At the trigger.** The API stops even when it writes no summary. `content` is then `null`, and `stop_reason` is `"compaction"`, or `"refusal"` when safeguards blocked the summary. Detect the block itself, not the stop reason alone. Since nothing was saved, the ordinary after-refusal steps for threads don't apply.

**Placement.** The block goes in an `assistant` message at the very start. If the request ends with an `assistant` message, that message may hold only the block.

**Task budgets.** The `task-budgets-2026-03-13` beta header can cause the block to carry `encrypted_content`. Leave the header off such threads, or drop `thread` if you need task budgets.

**Kept history.** The last row tempts developers who use async tools, because a thread started from the block tracks no running calls and can't take their later results, even with the call's turns added after the block. Keeping the history in a create request makes every continue request return 404.